# MCP Apps: The Foundation of Claude's Interactive Connectors

Claude's interactive connectors are built on MCP Apps, the open extension to the Model Context Protocol (MCP). The extension lets an MCP server bring its own interface into AI applications, and an app built on it is called an MCP App. Such an app is not tied to Claude: it can run in any AI application that supports the extension.

Claude's support for the extension has grown over time. Anthropic launched interactive connectors earlier in 2026, at which point they offered a small live view of a tool inside Claude. Up to November 10, 2026, MCP Apps in Claude mainly took the form of interactive views in the conversation.

The update Anthropic announced on that date widened the support. Claude now handles more of the MCP Apps extension, such as app tools, and also supports embedded sites. Together these allow a developer's full app to run inside Claude. For users, the effect is that a whole tool, where its connector supports it, can open next to the conversation.

Developers should note the release status. Anthropic put support for these capabilities into public preview for developers, said they could start building with them on the day of the announcement, and directed them to its docs to begin.